`group_by[]=rbac_group_id` on the legacy Claude Enterprise endpoint `GET /v1/organizations/analytics/user_usage_report` (scope `read:analytics`) breaks usage out by RBAC group, or team, using any-membership semantics. A user in several groups contributes their full usage to each of those groups' rows. The named-group rows therefore overlap, and their sum can exceed the organization total. For the true organization total, run the same query without `group_by[]`.